**From downloaded bytes to a string that Claude can read**

Three Python steps turn a remote JPEG into inline data for Claude: fetch the bytes with `httpx2.get(image_url).content`, encode them with `base64.standard_b64encode`, and call `.decode("utf-8")` to get a string. That string becomes the `data` value, next to a `media_type` that states the format. The result is a Messages API image block whose source type is `base64`.

```python
import base64
import httpx2

image_url = "https://platform.claude.com/docs/images/vision-example.jpg"
image_media_type = "image/jpeg"
image_data = base64.standard_b64encode(httpx2.get(image_url).content).decode("utf-8")

source = {
    "type": "base64",
    "media_type": image_media_type,
    "data": image_data,
}
block = {"type": "image", "source": source}
```